**Breaking down Claude Platform on AWS spending**

Invoicing for Claude Platform on AWS is handled by AWS Marketplace, and in AWS Cost Explorer the charge appears as an aggregated line item, the Claude Consumption Unit (CCU). For a split of spending across models and workspaces, open **Cost** in the Claude Console. Token counts by workspace, model, and dimension, which may lag a request by a few minutes, are on that console's **Usage** page.